"Recent Developments" is the fallback heading in the S&P Global plugin's Sales/BD (business development) tear sheet. It takes the place of Strategic Priorities & Management Commentary when earnings call data isn't available, a situation that the tear sheet's reference describes as common for private companies. Its content is pulled from whatever news or announcements the tools return, so the briefing still reports on the company's recent activity without an earnings call to draw from.